**I'm new to this. My Claude Managed Agents agent has skills and a memory store attached. If the sandbox runs on my own hardware, where do those live, and do I lose what the agent writes to memory?**

Anthropic stores both. With a self-hosted sandbox, meaning an environment whose `config.type` is `"self_hosted"` and whose tools execute in your container, the agent's skills and the contents of any attached memory stores are kept by Anthropic and copied into your sandbox for the session.

Memory edits aren't stranded on your machine, because changes sync back. If you run the Python SDK's `EnvironmentWorker` to execute tools, stop it by cancelling its task instead of killing the process: on cancellation it uploads changed memory files before exiting.